An app publisher classifies a month of store reviews by topic, looping over them with one immediate Claude call each. Nobody reads the results until the monthly meeting, and the bill is larger than the team likes. The developer has been trimming prompts to save money.

Work that can wait fits the Message Batches API, which takes many Messages requests together and processes them asynchronously. All usage through it costs 50 percent less than standard API prices. The reduction covers input tokens, output tokens and any special tokens, so both the review text sent in and the labels returned are billed at half price.

To get it, the developer submits the reviews with `client.messages.batches.create` in the Python SDK, polls for status, and collects the results. Processing can take up to 24 hours.